**Developer allow rules that widen the Claude Code sandbox**

Locking permission rules with `allowManagedPermissionRulesOnly` in managed settings doesn't prevent every developer-added allow rule from expanding Claude Code's sandbox. `Edit` rules are the case with no remedy: an administrator has no way to lock out those placed in a `--settings` file or in the developer's user settings. `WebFetch(domain:...)` allow rules also get through, but these can be stopped. The managed key for that is `allowManagedDomainsOnly`, written in full as `sandbox.network.allowManagedDomainsOnly`, with the value `true`.